**Formative check and flexible grouping under rule R5**

Rule R5 of the social studies reference in Anthropic's `k12-lesson-differentiation` skill defines the formative check as a concrete mid-lesson or end-of-lesson prompt that gauges readiness. A tiered exit ticket counts, while "monitor students" does not. The same rule defines flexible-grouping language: assignments to the Below, At and Above tiers are tied to evidence from this particular lesson and are explicitly revisable based on what the formative check reveals. Static ability tracks do not qualify.